**Scope of a session budget when there are many threads**

A session budget, the hard dollar cap in Claude Managed Agents (beta), applies to a session as a whole. In a multiagent session, where work runs in several threads, all threads draw on that single budget and none can be given a cap of its own. The threads are not priced at one common rate, however. Each thread's consumption is priced at the model that serves that thread, and the results count toward the shared limit.